**30-day retention and a host list for sandboxed commands in Claude Code**

Thirty days is the shipped retention period for local session data in one sample Claude Code configuration, and the `cleanupPeriodDays` key is where an organization enters its own period instead. The same configuration confines sandboxed commands to hosts that the organization has listed. Both behaviors come from `settings-hipaa.json`, part of the HIPAA settings example in the anthropics/claude-code repository, which an organization deploys as `managed-settings.json`.